**HIPAA eligibility: the entry for GitHub access**

HIPAA eligibility for GitHub access in Claude Managed Agents is listed as "Not eligible." GitHub access is the beta feature that mounts a GitHub repository in a session sandbox and connects the agent to the GitHub MCP server for pull requests. The status comes from its parent product: Managed Agents is not eligible for HIPAA, and that ineligibility covers all Managed Agents sub-features, GitHub access among them.